**Q: If we split traffic between two Claude Opus versions, does each get its own rate limit allowance?**

Not necessarily. Claude model rate limits are pooled: several model versions share one set of limits in a `model_group`. Two versions in the same group draw on the same allowance. The Rate Limits API, part of the Admin API, shows the grouping. Each `model_group` entry has a `models` field listing every model ID and alias that counts against it. An entry with `"models": ["claude-opus-5-5", "claude-opus-5-6"]`, for example, means Claude Opus 5.5 and Claude Opus 5.6 share limits.

To check a model string in Python:

```python
import anthropic

client = anthropic.Anthropic()

for entry in client.organization.rate_limits.list():
    if entry.models and "claude-opus-5-6" in entry.models:
        print(entry.group.id, entry.models)
```

The `entry.models` guard matters because `models` is `null` for groups that aren't model groups.